List Spend Limits, a beta endpoint of the Claude API, can be called with curl as shown below. The command sends a GET request to `/v1/organizations/spend_limits` with three headers: `anthropic-version` set to `2026-10-21`, the required `anthropic-beta` value, and a bearer token read from the `ANTHROPIC_API_KEY` environment variable. It returns the organization's spend limits. Claude Console organizations need early access preview access.

```bash
curl https://api.anthropic.com/v1/organizations/spend_limits \
    -H 'anthropic-version: 2026-10-21' \
    -H 'anthropic-beta: spend-limit-reads-2026-09-26' \
    -H "Authorization: Bearer $ANTHROPIC_API_KEY"
```